A founder named Adaeze has built a customer-support product on Claude. A large prospective buyer tells her it would like to pay using part of the commitment it already has with Anthropic, and she needs to find out how a vendor gets its product offered that way.

Her route is the partner waitlist for the Claude Marketplace, where organizations can use some of their existing Anthropic commitment to buy Claude-powered solutions. A company that wants to offer its solution there registers its interest to join the waitlist, through the page at claude.com/marketplace-partners. After she applies, Anthropic's team will follow up to discuss eligibility and next steps, so whether her product qualifies is taken up in that conversation. Anthropic says it is looking for Claude-powered products designed for the security, scale, and compliance needs of enterprise customers.